**One kind of request your organization has to fund**

Plan for a cost that linked customers can't take on. In the linked billing beta on the Claude API, certain requests go through only when your operator service account sends them and your organization is the payer; charging them to a customer yields an uncoded `400 invalid_request_error`. If Anthropic restricts your organization to billing customers, this workaround doesn't exist for you. The requests in question are those that use billable code execution features.